Bates-numbered productions, summarization and promotion to review are among the eDiscovery steps available to Claude through a marketplace listing. Also in reach are tagging, coding and coding-form management, plus document retrieval in three forms (metadata, text and markup) and access to document history. The listing that brings these capabilities to Claude is Epiq Discover, a set of tools for the Epiq Discover platform.